**Changing how a browser toolset behaves in the Anthropic Python SDK**

To switch browser tools on or off, check addresses, control uploads, ask for approval or add fields to the tool entry, a developer passes constructor options to the driver class. In that order, they are `configs`, `url_policy`, `file_policy`, `confirm` and `tool_configs` of `browser_toolset_20260801`. A different setting requires a fresh toolset instance and a fresh `client.beta.messages.tool_runner`. The three checks fail closed: an exception thrown inside the URL policy, the file policy or the confirm callback counts as a refusal of that call.

```py
# MyBrowser is your driver; my_url_policy and confirm are your own functions
browser = MyBrowser(backend, url_policy=my_url_policy, confirm=confirm)
```